**Which sign-in asks for `openid`, `email`, `profile` and the cloud-platform scope**

Four OAuth scopes, the permissions requested during Google consent, go together here: `openid`, `email`, `profile`, and `https://www.googleapis.com/auth/cloud-platform`. An administrator who sees this set requested by Claude Desktop on 3P is looking at the default for deployments on Google Cloud's Agent Platform (formerly Vertex AI) where users sign in with a Google account. The feature is called in-app Google sign-in, and setting both `inferenceVertexOAuthClientId` and `inferenceVertexOAuthClientSecret` enables it.